When a user wants Claude to check whether they are available or to find free time in their calendar, two tools cover the job. One is named `query_availability` and the other `find_next_available`. They draw on the BusyCal app on the user's Mac, and they are among the 21 tools supplied by the BusyCal plugin listed in the Claude marketplace.